**Q: So the prior-auth-review-skill announces every outside lookup it makes, before and after? Even the procedure code check?**

Yes. Anthropic's skill in the anthropics/healthcare repository marks MCP tool call transparency as required. Before each MCP or WebFetch call, Claude displays a concise notification naming the connector and the data being queried, for example "Verifying provider credentials via NPI MCP Connector..." After the results arrive, it gives a brief summary of findings, such as "NPI MCP Connector completed successfully - Provider verified: Dr. [Name] ([Specialty])". The rule covers all data lookups: NPI, ICD-10, CMS Coverage and CPT/HCPCS validation. The CPT/HCPCS procedure codes are checked by WebFetch to the CMS Fee Schedule.